The value `2026-10-21` appears in the example curl call that renames an RBAC Group through the Claude API's beta Update RBAC Group endpoint, which only Claude Enterprise organizations can use. It is sent as a string in a request header, and that header is optional for this endpoint. The header's name is `anthropic-version`, so the complete line reads `anthropic-version: 2026-10-21`.